A market research firm tags survey answers every night with the Claude Message Batches API, which processes large sets of messages asynchronously. Each request repeats the same long tagging guide, and old test batches have piled up. The developer wonders whether repeated text can be reused within batch jobs and whether stale batches can be removed.

Both are possible. The Message Batches API supports prompt caching, the Claude API feature that caches and reuses prompt content, and Anthropic optimized that support on January 10, 2025 to improve the cache hit rate. Setting a cache breakpoint after the shared tagging guide puts it to use. For cleanup, the Message Batches API has had a delete endpoint since December 19, 2024, which the developer can call for the unwanted batches.